**`web_fetch` and `web_search` on a research lead**

`web_fetch` and `web_search` are enabled explicitly in the lead's own `agent_toolset_20260401` `configs` when a Claude Managed Agents (beta) research lead verifies sources itself. The lead is the coordinator that delegates reading to workers and checks their reports. Its `default_config` sets the permission policy to `auto`. In the Python SDK:

```python
lead = client.beta.agents.create(
    name="Research lead",
    model="claude-opus-5-6",
    tools=[{"type": "agent_toolset_20260401",
            "default_config": {"permission_policy": {"type": "auto"}},
            "configs": [{"name": n, "enabled": True} for n in ("web_fetch", "web_search")]}],
)
```